Dog owners using a walking service got the same "your walker is on the way" text three times. The agent had asked for one text. The client, however, runs every pending request that it finds listed each time the session reports a pause.

In a Claude Managed Agents session created with async tools, several idle events (`session.status_idle`) can list the same tool call, including one that the client has already started. Appearing in an idle event does not make a call new, and running each call only once is up to the client. The check uses the call's event ID, here in Python:

```python
if call.id not in started:
    started.add(call.id)  # recorded before the tool starts
    send_text(call)       # the service's own code
```

An in-memory set is lost on restart, so `started` should be backed by storage that outlives the client.